Latency caused by long context in a Claude customer support bot can be cut by changing what goes into each prompt. Convert your information into vectors with embedding models (Voyage AI by MongoDB is one provider), then dynamically fetch what is relevant to the customer's current query and leave the rest out. This retrieve-per-query approach is Retrieval Augmented Generation, usually shortened to RAG.